**Q: I finished closing my months last week. I assume tax-prep won't make me do the whole close over again, right?**

Right. In Anthropic's small-business plugin, the tax-prep skill instructs Claude not to re-close a month that is already closed. Its wording is "Verify it and move on." A closed month here means one that is reconciled, has no open flagged items, and has its packet produced. For such a month, Claude confirms that the reconciliation stands and that nothing was posted after the close, then reports the result in one line. If only some of the months in scope are closed, Claude closes the open ones and verifies the rest.